**Q: Plan mode on Opus 4.6 (Vertex AI) stopped asking me before shell commands. How do I get the prompts back?**

Claude Desktop v6.28899.2 (2026-11-19) changed this for third-party deployments. On Opus 4.6 and Sonnet 4.6 with Bedrock, Vertex AI, Foundry or a Claude apps gateway, Auto mode's safety check decided on shell commands in Plan mode instead of asking you. Claude can enter Plan mode by itself, so the behavior can apply even when you didn't choose that mode.

Keeping the prompts required setting `autoModeEnabled` to `false`. That has a wider effect than Plan mode alone: it ends Auto mode on every model.